Every morning, a researcher opens Claude Code in her simulation project and pastes the same opening request from a notes file, assuming yesterday's typing is gone. She doesn't need the file. Claude Code keeps a history of the prompts she types, and Up-arrow recall reaches prompts from past sessions of the same project. In a new session in that project, pressing `Up` steps back to prompts she entered earlier.

The history also skips immediate repeats. Submitting the same prompt twice in a row records a single entry. Suppose she sends "summarize the config", then "rerun the tests", then "rerun the tests" again. Pressing `Up` brings back "rerun the tests", and the next `Up` lands on "summarize the config", the previous distinct prompt.